**An `allow` that has no effect on a plugin server**

If pre-approving a tool does nothing for a plugin's MCP server in Claude Desktop on 3P (third-party), the server may be one that Claude Code runs. Claude Code's own managed settings usually take precedence there without `parentSettingsBehavior: merge`, and hooks on such servers or to SSH hosts can't be stopped by any `toolPolicy` value. For the approval to count, `allow` has to be placed in `orgPluginSettings` or in a `managedMcpServers` entry with `transport: "policy-only"`.